Receiving more financial data than an analysis needs, or finding that a critical metric is absent, can both trace back to a vague request. The risk arises when Claude is linked to several financial tools and sources and the prompt gives no specific references. The remedy is specific, clear instructions to Claude: name the platform, the metrics and the period, as in segment revenue breakdowns from Daloopa. Doing so makes the results more accurate and takes less time. These connections rely on Claude Enterprise capabilities and may need existing provider licenses.